**Q: We've got a lead agent delegating to specialists, and details one specialist finds keep failing to reach the others. Is that a known weakness?**

It is. Anthropic's April 2026 article on multi-agent coordination patterns says that in the orchestrator-subagent pattern, the orchestrator (the lead agent) becomes an information bottleneck. When one subagent discovers something relevant to another's work, the information has to travel back through the orchestrator. Anthropic's example comes from code review: a security subagent finds an authentication flaw that affects the architecture subagent's analysis, and the orchestrator must recognize that dependency and route the information appropriately. After several such handoffs, Anthropic says, critical details are often lost or summarized away.